**Q: If I `/clear` in my Claude Code terminal, does my phone keep the old conversation on screen?**

It doesn't. A phone or browser connected through Remote Control, the Claude Code feature for continuing a local session from claude.ai/code or the Claude app, shows the conversation in your terminal as it happens. When you run `/clear`, the conversation resets on connected devices as well as in the terminal.

Compaction is mirrored too. While Claude Code compacts the conversation, connected devices display the progress, and afterward they show the point where the conversation was compacted.